**A colleague mentioned that Banner Health has an AI tool called BannerWise. I assumed it's only for doctors. Is that right?**

No, it is meant for the whole workforce. BannerWise is Banner Health's enterprise AI platform, powered by Claude Sonnet 4.5, and it is available to 55,000+ employees across the health system's hospitals and medical offices in six states. Banner had put the platform in the hands of every employee by the end of 2025. Its work also goes beyond clinical tasks: BannerWise handles communications, content creation, knowledge retrieval and complex document analysis.